**When does the judge in the Claude Cookbook RAG eval fail an answer that says nothing false?**

Two cases appear in the recorded end-to-end evaluation of the Claude Cookbook's Retrieval Augmented Generation (RAG) guide, published July 2, 2024, where Claude 3.5 Sonnet judged answers from Claude 3 Haiku, both older models.

The first is omission of a critical item. One reference answer listed three regions, the United States, Canada and Europe, and a generated answer that named only Canada and Europe was marked incorrect.

The second is a mismatch in content. A reference named question answering and text analysis, while the generated answer discussed text and code generation and tool use. The judge agreed that these were valid Claude capabilities but still failed the answer, because they were not the ones the reference named.